**Worked example: a team that reaches Amazon Bedrock through the Claude apps gateway**

A platform engineer runs the Claude apps gateway in one AWS account, while the team's Bedrock access sits in a second account. Developers use Claude Desktop and Claude Code, and their repositories contain AGENTS.md files. Claude Code 2.1.281 (September 23, 2026) addressed four of the engineer's needs.

**Crossing accounts.** The engineer sets `assume_role` on the Bedrock upstream, the gateway's route to Bedrock. The release added this key so that the gateway could assume an IAM role through STS and call Bedrock as that role, including a role in a different AWS account. One session per developer was optional, and the engineer enables it.

**Setting Desktop policy.** The engineer wants to set `disableBypassPermissionsMode` and `blockReadsOutsideWorkingDirectories` for Claude Desktop. Both were among the newer Desktop keys that the gateway began supporting in its `desktop` policy blocks.

**Labeling telemetry.** To mark sessions with a team name, the engineer uses `telemetry.resource_attributes` in the gateway config. It was added to attach fixed labels to telemetry from Claude Desktop and from `/login` sessions.

**Keeping AGENTS.md.** Some developers also run Claude Code on Bedrock. The release extended AGENTS.md support to Amazon Bedrock, Google Vertex AI, Microsoft Foundry, LLM gateways, and sessions with telemetry disabled, so their setup was covered once they updated.